**Q: A teammate ran a big batch job on our shared quota, and my eval came back with a pile of zeros. Coincidence?**

Probably not, if your runner combines maximum concurrency with a hot retry loop, one that retries without jittered backoff. In a shared-quota environment, that pairing converts another user's burst of traffic into zero scores in your results. For eval hill-climbing on a Claude app (change, rerun a fixed eval, repeat), running concurrency up to the rate limit is still right, but only when retries back off with jitter. Fix the retry logic, then check `errors.jsonl` for the affected round. If its retries and timeouts differ grossly from the baseline's, treat the round as void and rerun it.